Getting accurate numbers out of a chart, an image, or a table embedded in a document takes structured visual parsing, according to one plugin listing in the Claude marketplace. The listing puts documents with embedded visuals of this kind on its list of material for which the product is especially helpful. The product making this claim is LlamaParse, whose plugin lets Claude pull structured data from documents.